The finance lead of a subscription business has two worries on his spreadsheet: customers cancel every month, and the bill for the language model keeps drawing questions. He wonders whether any company has improved both numbers after changing models.

Anthropic's case study on Lex, an AI-powered writing platform, reports that it did. After fully implementing Claude, Lex had a 20-30% reduction in monthly customer churn, meaning the rate at which customers leave, and a 50% decrease in cost.

The cost figure has a specific baseline. Founder Nathan Baschez said the saving was measured against another model: "A 50% reduction in cost from a competitive model we had previously used was helpful to the business!" When the finance lead cites these results, he should describe the 50% as relative to Lex's earlier model and both results as following full implementation.